**I keep seeing "pairwise" and "pointwise" in discussions of model-graded evals. How do I tell which one my Claude app needs?**

Ask what number you want at the end. A pairwise judge looks at two outputs for the same input, usually the current system's and a baseline's, and picks the better one. Across cases that yields a win rate against the baseline, which suits inherently comparative questions such as a model migration or v1 versus v2 of a prompt.

A pointwise judge reads one output along with the input and a rubric, then returns a score. You get an absolute number for each case, and it works when no baseline exists. A brand-new feature points to pointwise; "did the rewrite help?" points to pairwise.